A training lead has been told to introduce an AI assistant to her company, and she worries that good ideas will stay with the few people who discover them. Chronograph's rollout of Claude Enterprise, described in Anthropic's case study, offers one plan. The portfolio monitoring and analytics company used a structured two-month process. In the first month it established knowledge-sharing systems: searchable databases of successful prompts, Projects (which it uses for collaboration) and Artifacts (which it uses for rapid prototyping). In the second month it launched "AI Salons," where colleagues demonstrate real-world applications. The case study says these sessions accelerated adoption across teams. It also reports immediate productivity gains as teams began using Claude for email drafting, data analysis and document review.